**We deploy across AWS and Google Cloud. Will skills for Claude Managed Agents be there on both, and is the setup identical?**

They are available on both, in beta, under the beta header `managed-agents-2026-04-01`. The supported platforms are:

- Claude API
- Claude Platform on AWS
- Claude Models on Google Cloud (Anthropic managed)
- Amazon Bedrock

The setup is not identical everywhere, so check which AWS offering you use. The usual routes for a skill, a reusable file-based package of expertise, are the agent's `skills` array and a GitHub repository mounted on the session, with custom skills uploaded through the Skills API. On Amazon Bedrock, agents get their skills from folders, and neither the Skills API nor a GitHub repository is involved.